Federation setup is done at a ferry-timetable startup, and the workload has an identity token. The engineer now wants to fire a manual cURL request that creates an agent session but isn't sure what value the request should authenticate with.

Workload Identity Federation on the Claude API adds one step between the two. The workload exchanges its identity token for an access token, and the access token is what the cURL request uses. For creating a Claude Managed Agents session (beta) with file references in `metadata`, federation is set up with the default `workspace:developer` scope.

The sequence for the engineer is to perform the exchange, place the resulting access token in `ANTHROPIC_AUTH_TOKEN`, and have cURL read it from there. The variable belongs only in the shell that runs the cURL request. `ANTHROPIC_AUTH_TOKEN` takes precedence over the federation settings, so it shouldn't be set anywhere else.